**Telling custom limits from inherited ones**

*New to the Claude Admin API. I'm looking at a workspace's rate limits with inherited values included. How do I know which numbers somebody set on the workspace and which come from the organization?*

Read the `source` field on each limit in the Rate Limits API response. `{"type": "workspace"}` marks an override stored on the workspace. `{"type": "organization"}` marks an inherited value, and in that case `value` equals `org_limit`, the organization-level value for the same limiter. These two items came from a workspace list request with `include_inherited=true`:

```json
[
  {
    "type": "requests_per_minute",
    "value": 1000,
    "org_limit": 4000,
    "source": { "type": "workspace" }
  },
  {
    "type": "output_tokens_per_minute",
    "value": 800000,
    "org_limit": 800000,
    "source": { "type": "organization" }
  }
]
```

The first is an override, and the second is inherited.